Share audio in the Zoom Video SDK for Web is the system or tab audio sent along with a screen share, turned on with the `audio: true` option of `startShareScreen`. It requires a user gesture. The screen share guide of the Zoom plugin in the anthropics/knowledge-work-plugins repository attributes this condition to browsers, which require user interaction before audio can be shared.

```javascript
// Share screen with system/tab audio
await stream.startShareScreen(canvas, {
  audio: true,
});
```